If `4471B` could be either `PN-4471-B` or `AX-4471-B`, no match is made: every candidate is reported and the plant decides. A missing prefix is bridged only when a single part on the `parts` tab fits after its prefix is removed, and the log must then name that prefix. Plain punctuation differences, as among `PN_4471_B`, `PN4471B` and `PN-4471-B`, reduce to one form for comparison. Together these rules are rung 3, "Normalize punctuation," of the normalization ladder in the `data-consolidate` skill of Claude for Manufacturing.